**Q: If I were a chart abstractor, I'd be wary of software that just hands me answers. Can people see why Carta Healthcare's Lighthouse picked a value?**

They can. For every data point that Lighthouse extracts from patient records, abstractors see the supporting evidence and Claude's rationale. Abstractors are the trained staff who turn those records into clinical registry data, and this view lets them validate findings and exercise clinical judgment rather than simply accept outputs. Anthropic's April 8, 2026 article on Carta Healthcare says that Lighthouse isn't a black box and that building trust with abstractors came down to transparency. One of the company's abstractors put it this way: "Lighthouse doesn't replace my judgment. It enhances it."